To stop a turn from being added to the history automatically in PHP, modify the runner's state from the loop body. In the Claude API's beta tool runner for the PHP SDK, two methods do this: `setMessagesParams()` and `pushMessages()`. Once either one is used within `foreach ($runner as $message)`, the runner leaves out that iteration's assistant message and tool results and carries on from what the code set. Keeping the conversation valid becomes the developer's job, and changes should be conditional so that the loop can still exit. The current values come from the reader, `getParams()`.

```php
$runner->setMessagesParams(['maxTokens' => 2048]);
```